RingCentral Phone for Claude does more than look things up. Its Claude marketplace listing says that, once a user is ready to follow up, the plugin can also help send SMS messages through RingCentral. Among the tools named on that listing is `message_store_create_smsmessage`, which appears alongside the many tools for reading calls, messages and contacts.